**I believe newer Claude Code versions let `git worktree prune` clean up the worktrees Claude creates. Is that so?**

That's right, from Claude Code 2.1.157. Worktrees managed by Claude are left unlocked when the agent finishes, which allows the ordinary git commands `git worktree remove` and `git worktree prune` to clean them up. The release made one more worktree change. `EnterWorktree` gained the ability to switch between Claude-managed worktrees mid-session, so moving from one such worktree to another can happen within the session that is already running.